Browser use is one of the Claude API's client-side tools. With it, Claude drives a browser that the developer's application runs: Claude requests actions such as `navigate` or `screenshot`, the application carries them out, and the application sends the results back in its next request. The tool type is `browser_toolset_20260801`, and no beta header is required. Supported models are Claude Opus 4.8 and later, Sonnet 5 and later, Haiku 5.5, and Fable and Mythos models. Managed Agents doesn't offer it.